**Claude Mythos 5.1 to 5.2 looks like a point release. Can we keep our tuned effort setting, prompts and response parser as they are?**

Revisit all three. In the parser, handle `stop_reason: "refusal"`, which marks a declined request, and read `stop_details.category` before you touch the response content. For tuning, re-run your effort sweep on Claude Mythos 5.2, trying the effort levels again instead of inheriting the Claude Mythos 5.1 choice, and take fresh cost and latency baselines. Prices have moved too: $8 USD per million input tokens and $40 USD per million output tokens, versus $10 USD and $50 USD. Finally, review the system prompts, skills and other instructions that you carry over, since they were designed for an earlier model.